# Troubleshooting approval results in the Claude Agent SDK

These entries concern the `canUseTool` callback (`can_use_tool` in Python), which an application passes in its query options to approve or deny Claude's tool calls.

## An approved call was denied with a validation error

Check the Claude Code version. Before v2.1.207, an allow result without `updatedInput` was rejected, and the tool call was denied with a validation error. Including the field avoids that failure. Also compare the return value with the two response types. In TypeScript, they are `{ behavior: "allow", updatedInput }` and `{ behavior: "deny", message }`. In Python, they are `PermissionResultAllow(updated_input=...)` and `PermissionResultDeny(message=...)`.

## The tool ran with Claude's original parameters after the user edited them

An allowed tool uses the input Claude requested unless the callback returns a modified one. If the callback builds an edited copy, that copy has to be the value of `updatedInput` in TypeScript or `updated_input` in Python.

```typescript
// edited is the application's modified copy of input
return { behavior: "allow", updatedInput: edited };
```

## The user chose "always", but a new session asks again

Look at which permission suggestion the callback sent back. The third argument offers `suggestions`, which are `PermissionUpdate` entries, and the allow result applies one through `updatedPermissions` (`updated_permissions` in Python). A suggestion with the `localSettings` destination records the rule in `.claude/settings.local.json`, which lets future sessions skip the prompt for matching calls. Confirm that the callback returned such an entry and that the rule appears in that file.